A developer building a catalog search tool for a public library system is about to put his own AWS encryption key on a workspace. His change ticket asks whether anything else about the workspace will change.

One more thing does. On Claude Platform on AWS, attaching a customer-managed encryption key (CMEK) also turns on Access Transparency for that workspace, unless it is already on. Access Transparency can't be turned off, and the key attachment can't be undone either, so the ticket should list both as permanent.

Two prerequisites relate to this. The Compliance API must be on, and Anthropic must have approved your organization for Access Transparency. Without these, Anthropic can refuse to attach the key. Confirm both before clicking **Save** under **Encryption key** on the Claude Console's Data retention page.